**What a Claude Tag Bundle's repository lists reveal, and what they omit**

A Claude Tag Bundle can give Claude access to GitHub repositories wherever the Bundle is attached in Slack. The Claude Tag API, a beta available only to Claude Enterprise organizations, exposes this access through the Bundle repositories endpoints, which get and update the repositories on a Bundle. Reading requires an Enterprise Admin API key with the `read:claude_tag` scope and the Bundle's `capp_` ID.

In the Python SDK, a single call fetches both lists:

```python
client = anthropic.Anthropic()

result = client.beta.organization.claude_tag.bundles.repositories.retrieve(
    "capp_011CZkZjLP1cWxj5EtMmdgbq"
)

for repository in result.repositories:
    print(repository)
```

The `repositories` field names what Claude may write to, and write access includes reading. The `read_only_repositories` field names what Claude may read without writing.

These two fields describe only part of the picture. A Bundle can hold GitHub access that appears in neither list, so the response falls short of a full audit. Access to the repositories of a personal account is one example of what can be missing.

The clearest case is a Bundle for which both fields come back as empty arrays. An administrator might conclude that Claude reaches no code through this Bundle, but that conclusion isn't safe. A Bundle with nothing in either list may still carry access, including to a personal account's repositories. An accurate report on such a response says that no repositories are listed, and it avoids the stronger claim that none are reachable.